**Q: I wrote my own JSON schema for a computer tool. The Claude API still scans the screenshots I send for prompt injection, right?**

Not according to the README of Anthropic's computer-use-best-practices demo (anthropics/claude-quickstarts). It states that the API runs computer-use-specific safety classifiers, including prompt-injection detection on screenshot content, **only** when the request declares the Anthropic-defined computer tool. A request with an explicit, self-written schema is on the generic safety path. In that case you must rely on your own prompt-injection mitigations, and the README names three: the instructions in the system prompt, isolation in a virtual machine, and your own monitoring. The demo itself uses the explicit schema by default, and it offers `CU_USE_HOSTED_COMPUTER_TOOL=true` for developers who want the classifiers.